Getting Claude running as an app on a Mac or a Windows PC takes a download, an install, a launch, and a sign-in. The user clicks "Download" for the matching operating system and opens the resulting file, which finishes the setup. Afterward, Mac users find Claude in the Applications folder, while Windows users find it in the Start menu. Signing in with an account is the last step before use. This is the installation procedure for Claude Desktop on macOS and Windows; Linux follows separate steps.